Three aquarium shops run the same Go tank-care advisor, each configured with a different Claude model. The request code is identical and never mentions reasoning, yet the developer sees reasoning blocks in responses from two shops and none from the third.

The models differ in what an unset `Thinking` field means. In the Anthropic Go SDK, `Thinking` on `MessageNewParams` controls Claude's internal reasoning, and leaving it out has these results:

- **Opus 4.7 and Opus 4.8:** an unset field meant no thinking.
- **Claude Opus 5:** thinking is on by default and runs adaptive, the mode where Claude decides when and how much to think.
- **Claude Opus 5.5, Claude Opus 5.6 and Claude Sonnet 5.6:** thinking is always on.

A shop on Opus 4.8 therefore gets no thinking from this code, while shops on Claude Opus 5 or Claude Opus 5.6 receive `ThinkingBlock` content before the final `TextBlock`.